**Building with the Claude API**

Building with the Claude API is a Claude Academy course that covers the full spectrum of working with Anthropic models through the Claude API. Its topics are prompting, tool use, RAG, agents, MCP (Model Context Protocol), and production patterns. The course has 67 lessons and 8 quizzes and runs about 9 hours. Claude Academy lists it as one of three "Start here" courses for Claude Platform.